**Who is allowed to accept the Platform Zero Data Retention terms for linked organizations?**

*I'm an admin of our main Claude API organization and of a second one linked to it in the Verification Portal. We also have a linked org on Microsoft Foundry where I'm not an admin. Can I click accept, or do we need to find someone else?*

You can accept. Whoever accepts the Platform Zero Data Retention terms has to be an admin of every linked organization, with three exceptions: organizations on Claude Platform on AWS, on Claude Models on Google Cloud (Anthropic managed), and on Microsoft Foundry. Your Foundry organization is among the exceptions. Had you been missing admin rights on the second Claude API organization, someone with admin rights on both would have to accept.